**Q: I've shipped a Zoom integration that posts as a user with only a Client ID and Client Secret. I assume the same pair is enough for a chatbot?**

It isn't, according to the checklists in `build-zoom-team-chat-app`, the Team Chat skill of the partner-built Zoom plugin in Anthropic's knowledge-work-plugins repository. The Client ID and Client Secret are what the checklist asks for with the Team Chat API, which sends messages as an authenticated user. The Chatbot API, which sends messages as your bot, calls for five credentials: Client ID, Client Secret, Bot JID, Secret Token and Account ID. You have three more to collect.

Authentication differs as well. The skill says the Team Chat API uses User OAuth (`authorization_code`) and the Chatbot API uses Client Credentials (`client_credentials`), and that the two types are not interchangeable.